**Q: Writing a runbook. What exact text comes back from the Compliance API when a project ID is missing, per endpoint?**

Two strings, both delivered as HTTP 404 with `error.type` set to `not_found_error`.

The project detail, attachments, and collaborators endpoints say:

```text
No project is found with the provided id.
```

`DELETE /v1/compliance/apps/projects/{project_id}` says:

```text
No project found with provided id, or it has already been deleted.
```

Either one means the ID doesn't exist or the project has been deleted, or that it is a project in the new projects experience that the API doesn't return. The strings are stable enough for a runbook, but they might be reworded over time, so code should match on the status code and `error.type`.